**Changed only the model to Claude Opus 5.6. Now every request is a 400. Thinking config is untouched. Why?**

The untouched config is the likely cause. If it looks like this Python argument, it is extended thinking with a fixed budget:

```python
thinking={"type": "enabled", "budget_tokens": 10000}
```

Claude 4.7 and later models, Claude Opus 5.6 among them, reject `"enabled"` as a `thinking.type` and return a 400 error. On Claude Opus 4.6 and Claude Sonnet 4.6 the same value is merely deprecated, so it can go unnoticed until an upgrade.

Convert the request to adaptive thinking, in which Claude thinks when the request calls for it, before you switch models. Remove the budget, then use `thinking={"type": "adaptive"}` and set the depth with `output_config.effort`.